The StockPilot `forecasting` skill passes its result, `{forecast_qty, confidence, flags}`, into the reorder-policy skill and warns against dropping confidence or flags, since they are part of the contract. If `confidence < 0.6`, reorder-policy escalates rather than auto-ordering. In the worked example, "Reorder SKU-0091 for next month's promo," the subagent returns:

```json
{"forecast_qty": 2100, "confidence": 0.41, "method": "baseline_mean_no_comparable_promo", "flags": ["promo_uplift_uncertain"]}
```

Because 0.41 is below 0.6, no purchase order is created, and the agent escalates via notify-templates for a human call.